**Rethrowing the cause when an async Claude stream fails in Java**

To rethrow the `Throwable` behind a broken stream, your code first has to obtain it. The Anthropic Java SDK passes it inside an `Optional<Throwable>` at completion, so confirm that a value is present and then unwrap it with `error.get()`. The object that receives this callback also sees each streamed `RawMessageStreamEvent` through `onNext`. It is an `AsyncStreamResponse.Handler`, given to `subscribe()`.

```java
client.async().messages().createStreaming(params).subscribe(new AsyncStreamResponse.Handler<>() {
    @Override
    public void onNext(RawMessageStreamEvent chunk) {
        System.out.println(chunk);
    }

    @Override
    public void onComplete(Optional<Throwable> error) {
        if (error.isPresent()) {
            throw new RuntimeException(error.get());
        }
    }
});
```